**Q: If segment revenues don't add up to total revenue, I assume the S&P Global tear-sheet skill still prints the total row. Right?**

It does not. The tear-sheet skill in the S&P Global plugin (anthropics/financial-services repository) has Claude verify, when showing revenue by segment, that the segments sum to total revenue within rounding tolerance. If they don't, the total row is omitted "rather than publishing inconsistent math."

Two related arithmetic checks run in the same calculation pass. Columns labeled "% of Total" must sum to about 100%. And when a tear sheet shows both EV (enterprise value) and the EV/Revenue multiple, Claude verifies that EV / Revenue approximately equals the stated multiple.